**Answer stops after one sentence when I print `content[0]`**

*That worked until I added search results with citations to my Messages API call. Is Claude truncating?*

The rest is probably in the later blocks. When Claude answers from `search_result` blocks, the reply comes as several `text` blocks. Those that draw on a search result have a `citations` array, while connecting phrases such as "To set this up from scratch, you'll need to " have none. Walk the whole list and treat citations as optional. With the response parsed from JSON into a Python dict:

```python
for block in message["content"]:
    if block["type"] != "text":
        continue
    print(block["text"], end="")
    for citation in block.get("citations") or []:
        print(f" [{citation['source']}]", end="")
```